Rachel, a clinical fellow setting up tools for a new California clinic, wants to know which reference data the tracker uses when it judges whether a student's date looks reasonable.

In the `deadlines` skill of the legal-clinic plugin (Anthropic's claude-for-legal repository), those typical ranges are called plausibility bands, and they are keyed by jurisdiction. The skill loads them from:

```
references/plausibility-bands/{state}.md
```

Here `{state}` is the two-letter code for the clinic's jurisdiction, taken from `~/.claude/plugins/config/claude-for-legal/legal-clinic/CLAUDE.md`. Federal bands always load alongside the state file. The plugin ships two files as starting points: `references/plausibility-bands/CA.md`, which is fully populated, and `references/plausibility-bands/IL.md`, which is a placeholder structure. With California set as the jurisdiction, Rachel's clinic gets the populated `CA.md` table plus the federal bands.